A release is running late, and an engineering manager has a meeting in an hour where she must explain the delay and propose what to cut. Her executive, meanwhile, would rather not open another tool to check status.

Command by Asana, Asana's product for managing large engineering teams, serves both, according to Anthropic's September 29, 2026 article on Asana. Because the cycle data is all in one place, a manager can ask in chat why a release is off track and what tradeoffs would bring it back. Command answers from the data with what's driving the signal and which changes to trade.

All of it is exposed through Asana's MCP server, the connection that lets an assistant like Claude read it. Someone like Chief Product Officer Arnab Bose or his CTO counterpart can therefore ask Claude what's on track without opening Command.